**I've built a lot of decks with Claude and always figured the effort level only mattered for the writing. Does it make any difference to how the slides look?**

It affects the design too. Raising the effort level in Claude's model menu helps most when Claude has to combine several sources, such as discovery notes, RFPs and past proposals, into one cohesive story. The extra effort gives Claude time to plan how those pieces fit together.

At a higher level, Claude also reasons more carefully about visual hierarchy and slide structure, so you spend less time repairing layouts and formatting afterward. The gain in polish is noticeable on decks that include data visualizations or complex information.